Priya manages a regional sales team, and every Monday someone copies open deals and support cases out of Salesforce into a team channel by hand. She wants to ask for that information in the channel and get it directly from the CRM.

The Salesforce connector for Claude Tag fits this need. Once Salesforce is connected, Claude can read accounts, contacts, opportunities, and cases in any channel where the connector is on. Priya also wonders whether Claude might change deal records. It can update CRM records, but only when write access has been granted; otherwise it reads. An admin adds the connector under **Organization settings > Claude Tag > Claude's connectors**, and Priya's team then asks Claude in a channel where the connector is turned on.